# Anatomy of a plugin entry in a Claude Code marketplace

A Claude Code plugin marketplace is a directory or repository whose `.claude-plugin/marketplace.json` file lists plugins and says where to fetch each one. The list is the `plugins` array, and each plugin that you distribute occupies exactly one object in it, called a plugin entry. A catalog grows by one object per plugin, so a second plugin needs a second object.

```json
{
  "name": "my-first-plugin",
  "source": "./plugins/my-first-plugin",
  "description": "A greeting plugin to learn the basics"
}
```

Most entries need only these three fields:

- **`name`** is the identifier that users type before the `@` when they install.
- **`source`** tells Claude Code where to fetch the plugin. It is a relative path string when the plugin lives inside the marketplace directory, and a source object when it lives outside.
- **`description`** is the line shown beside the plugin when users browse the marketplace in `/plugin`.

A relative `source` is resolved from the marketplace root, which is the directory that contains `.claude-plugin/`. Although `marketplace.json` sits inside `.claude-plugin/`, the path does not begin there, so it should not climb out with `..`.

The entry's `name` is one of two names that the plugin carries. This entry name forms the install id, `<entry-name>@<marketplace>`. Users type that id to install, `claude plugin list` displays it, and Claude Code writes it as the key under `enabledPlugins` in their settings file. The other name is the manifest name, the `name` in the plugin's own `plugin.json`. It prefixes the plugin's skills, as in `/my-first-plugin:hello`, and it is the argument that `claude plugin details` takes.